The API reference snapshot behind the Meeting SDK Android Guide includes maps of classes, interfaces and functions. These maps were taken from the `index.html`, `annotated.html`, `classes.html`, `files.html` and `functions*` pages. The guide, which covers integrating the Zoom Meeting SDK on Android, is a file in the partner-built Zoom plugin for Claude in the GitHub repository anthropics/knowledge-work-plugins, and it lists this API snapshot as part of its validation record.